**Q: I've built Zoom REST integrations for years. Will the broad scopes I'm used to carry over to the Zoom MCP server in the Claude plugin?**

Not as they are. According to the `zoom-mcp` skill in the partner-built Zoom plugin (anthropics/knowledge-work-plugins), Zoom MCP uses MCP-specific granular scopes, and that set is not the same as the older broad REST scopes. The key OAuth scopes it lists for the main Zoom MCP server are:

- `ai_companion:read:search`
- `meeting:read:search`
- `meeting:read:assets`
- `cloud_recording:read:list_user_recordings`
- `cloud_recording:read:content`
- `docs:write:import`
- `docs:read:export`

In this plugin, the documented path for MCP tool use is a General app with user-level OAuth, so check that app against this list.